**Q: Anthropic only has the one Claude Code plugin marketplace, right? The official one?**

No, there are more. Alongside the official `claude-plugins-official` marketplace, Anthropic publishes topic-specific marketplaces (plugin catalogs defined in a repository), such as `anthropics/skills` and `anthropics/knowledge-work-plugins`. You add these yourself in a Claude Code session with `/plugin marketplace add <owner>/<repo>`:

```
/plugin marketplace add anthropics/skills
/plugin marketplace add anthropics/knowledge-work-plugins
```

Once a marketplace is added, it counts among your marketplaces, so running `/plugin` in an interactive session shows its plugins on the **Discover** tab. Those two repositories are examples of the topic-specific marketplaces and not necessarily the whole list.